**If I put instructions on a Slack channel in Claude Tag, they replace the workspace's instructions, right? And how long can they be?**

They don't replace them. Claude Tag instructions add up across settings levels: the text of every level that sets them is joined, broadest first, so a workspace's text comes before the channel's own. The `instructions` setting holds up to 8,192 characters, counted after leading and trailing white space is trimmed. Sending null or blank text clears it. You can supply a channel's instructions in the `settings` object of the beta Claude API request `POST /v1/organizations/claude_tag/slack_channels`, keeping in mind that Claude gets the broader levels' text as well.